**What a security firm needs before using CVP access for clients**

Consider a penetration testing firm that wants to use Claude's elevated cyber access in engagements for its customers. Holding Red Team Access or another tier meets only one of two requirements. The firm must also be approved for external use, which in most cases means approval as a managed service. Client work is covered under the Cyber Verification Program only when both approvals are in hand.